**Q: Base URL for cloud provider connections in an Enterprise Admin Console org: supported in Claude Code? And what happens on GovCloud without one?**

Claude Code 2.1.336 added support for a base URL on four kinds of connection: Amazon Bedrock, Mantle, Google Cloud's Agent Platform and Microsoft Foundry. This applies to organizations managed in Anthropic's Enterprise Admin Console.

For AWS GovCloud, the same version changed Amazon Bedrock connections that have no base URL to use the FIPS endpoints. That change has three conditions: the connection is Amazon Bedrock in AWS GovCloud, no base URL is set on it, and the organization is managed in the Enterprise Admin Console.